API key authentication can be turned off by the admin of a Console organization, and Claude Code then shows "Your organization has disabled API key authentication". The recovery hints in that message all point to signing in with a claude.ai account. If you need API key authentication for automation, ask your organization admin to re-enable it in the Console.